Three rewrites later, a genealogy site's request to summarize an old ship manifest is still declined by the Claude API. The developer has softened the phrasing, shortened it, and restated the purpose, and each response has `stop_reason` set to `refusal`.

At this point the next step is to ask for help. When a reworded request is still declined, contact support and include the request ID. The route is described at https://support.claude.com/en/articles/9015913-how-to-get-support.

Before writing, the developer should locate the request ID of the declined call and put it in the message. It is also worth confirming that the rewording replaced the declined turn. A conversation that still holds that turn keeps getting refusals from the same model, whatever is added after it.